The `inline-tools-2026-09-15` beta header on the Claude API covers two kinds of mid-conversation tool change: by value, where a `role: "system"` message carries the full definition, and by reference, where the message points to a tool that is already declared. A request that sends it does not need `mid-conversation-tool-changes-2026-07-01` as well. Placement rules for tool changes are identical under the two headers, and one of them forbids a tool change directly after a paused assistant turn.